**Self-test: five claims about September 2026 Claude Platform releases**

Decide whether each claim is true before reading the answer.

**1. "Claude Opus 5.5 launched at a higher price than Claude Opus 5."** False. On September 22, 2026, `claude-opus-5-5` launched at $4 / $20 USD per MTok, while Claude Opus 5 is $5 / $25 USD. It targets long-running agentic coding and knowledge work, with a 1M token context window and 128k max output tokens.

**2. "Because adaptive thinking is always on for Claude Opus 5.5, sending `thinking: {"type": "enabled", ...}` is harmless."** False. That value returns a 400 error, and so does `thinking: {"type": "disabled"}`. Omit `thinking` and set depth through the effort parameter.

**3. "Sending the `cache-diagnosis-2026-04-07` header is enough for cache diagnostics to store a fingerprint."** False as of September 9, 2026. A header-only request was accepted but stored nothing, so pointing `previous_message_id` at it later reports `previous_message_not_found`. Every turn needs the `diagnostics` object, with `"previous_message_id": null` on the first.

**4. "On-demand compaction on the Claude API must replace the whole conversation."** False. This Messages API beta (September 14, 2026, header `compact-2026-09-04`) lets you keep recent turns word for word after the summary, pick the moment yourself and run the request in the background. On models with preserved thinking, thinking in the kept turns can remain valid.

**5. "The `ant` CLI can approve a pending Claude Managed Agents tool call."** True. Version 1.32.0 (September 10, 2026) added `ant beta:sessions connect`, which follows a session live, sends messages, and allows or denies waiting calls. The `--web` flag opens the session in a locally served Claude Console viewer instead.